**Q: So, Anthropic turned on Legacy ZDR for our production Azure subscription a while back, and we call Claude through Microsoft Foundry there. A sister team just created a new subscription for their own Foundry resource. Do they inherit it since we're the same company?**

They don't. On Microsoft Foundry, legacy zero data retention (Legacy ZDR) is enabled for one Azure subscription at a time, and it is off for any subscription where Anthropic hasn't enabled it. ZDR on your production subscription doesn't carry over to the new one. ZDR on a Claude Console organization wouldn't carry over either.

The sister team needs a request for their subscription, made through your Anthropic account team or your Microsoft seller and subject to Anthropic's approval.